**Two numbers to compare before iterating on a Claude app**

A developer would adopt a new tool description if it lifted the pass rate by eight points. Their eval has 16 cases run once, so `1/sqrt(n·reps)`, with n cases and reps repetitions, puts its noise near ±25 points. Seen together, the figures show that the gain would be lost in the wobble, however easy the set was to review. Setting the noise floor beside the target improvement is how an eval meant for hill-climbing gets sized against detectable change.